**Getting Claude to cite results from your own search system**

An application sometimes retrieves passages with its own search and wants Claude's answer to cite them just as it would cite findings from web search. Claude Platform supports this through content blocks built to contain developer-supplied results, labeled with a source and a title. The feature is called search results, and the results inside the blocks come from the developer's search.